**I assume every developer has to file a ticket with IT before using a model in Kilo by Anaconda, the way we do with other tools. Is that how it works?**

That isn't how its Claude marketplace listing describes it. Kilo by Anaconda has what the listing calls built-in governance: the organization sets its model allowlists (the lists of models people may use), its regions and its team budgets once. SSO, OIDC and SCIM, which cover single sign-on and user provisioning, are described as already set up. With those settings in place, the listing says developers can use the approved models without filing a request.